# Self-check: true or false on Claude Tag retention

Claude Tag is Claude working in Slack. These statements concern what Anthropic stores for it and the Enterprise plan setting **Retention period for Claude Tag sessions**, which deletes inactive sessions.

**1. When a session is deleted by the setting, Claude's memory goes with it.**
False. Memory stays, as do artifacts, network events, routines, the ongoing session of a routine that's on, and the messages and files in Slack.

**2. Every direct message with Claude is covered.**
False. A one-to-one direct message session is outside the setting if the member starts it while their Claude account is connected through a personal plan or another organization. The earlier Claude in Slack isn't covered either.

**3. A session can exist beyond the saved period.**
True. Sessions from early access, runs of older routines, and coding sessions that Claude starts on a member's own account from a direct message are examples.

**4. Deleting a thread reply or an attached file in Slack clears it from the transcript.**
False. The reply stays and Claude isn't notified, and the file's copy stays with the session. An edit reaches Claude as a note, and both versions of the text are kept.

**5. Any Claude Tag admin can change the period.**
False. Admins, like Owners, can read it on the **Retention policy** row in **Organization settings > Claude Tag**. The row's **Edit** button, a link to **Data and privacy**, works for an admin only with **Privacy** in their role: **Can view** to open the period, **Can manage** to change it.

**6. An Owner who finished setup always sees the setting.**
False. Seeing neither the **Retention policy** row nor the setting's own row means the organization lacks access.